**Q: I can just subscribe to OFAC's RSS feed to catch new sanctions designations, right?**

Not anymore. The source catalog for the reg-feed-watcher skill in Anthropic's regulatory-legal plugin puts a ⚠️ warning on OFAC Recent Actions because its RSS feed was retired on January 31, 2025. That mark means an entry should be verified before you configure it.

Email is the supported push channel. You subscribe through GovDelivery with the code USTREAS:

```
service.govdelivery.com/service/multi_subscribe.html?code=USTREAS
```

The page itself, `https://ofac.treasury.gov/recent-actions`, has a browsable list and needs no authentication. It covers sanctions designations, general licenses and FAQs. The catalog's URLs were verified as of May 2026.